Using tool search, the Claude Platform approach in which Claude discovers tool definitions on demand, has a cost and a benefit. The cost is a small amount of latency: looking up a tool takes one additional turn. The benefit is a large drop in baseline context usage, since the definitions are no longer loaded into the context window upfront and stay out until Claude asks for them.